**Decision guide: what to bring to the Norton plugin in Claude**

The Norton plugin is an add-on from the Claude marketplace that works inside a Claude chat. Norton's listing describes two kinds of request it handles, and the choice between them depends on what the user has in hand.

*You have a specific suspicious item.* Share it. Norton says the plugin accepts suspicious emails, texts, messages, images or links and gives instant analysis plus cyber safety guidance. The timing matters in Norton's description: the guidance is meant to help you avoid phishing, scams and malicious content before you click. An unexpected text containing a link is an example of something to share first and open later, if at all.

*You have a general question.* Ask it in the same conversation. According to Norton, the plugin answers everyday questions in four areas:

- security
- privacy
- identity protection
- device performance

Norton presents these as trusted answers delivered where you are already chatting with Claude.

*You want to know what the plugin includes.* Its marketplace listing names seven tools: `cybersafety_scam_check`, `cybersafety_threat_advisor`, `product_kb_support`, `message`, `email`, `troubleshooting` and `recommendations`.

For background, Norton states that the scam detection is real-time and AI-powered, with the Norton Genie AI assistant backing it.